The effective-limits endpoint, `GET /v1/organizations/spend_limits/effective`, tells a Claude Enterprise admin which spend limit applies to a member. In workflows that combine the Spend Limits API with the Usage and Cost Analytics API, it is the second call. The first goes to the analytics cost endpoint, which reports the organization's spend across a date range and can group that spend by member. The cost results show which members deserve attention, and the effective-limits call then supplies the cap for each of them. The Spend Limits API is not available to Claude Platform (Claude Console) organizations.